**PHP calls that never sent a beta can still be affected**

Even a Claude PHP SDK call that lists or retrieves models without any beta header deserves a look when adopting API version `2026-10-21`, if its arguments are unnamed. Dropping `betas` from the two non-beta methods closed a gap in their parameter lists, so later values are expected one slot sooner. The two parameters that moved up are `workspaceID` and `requestOptions`, and the change covers `$client->models->list()` as well as `$client->models->retrieve()`.